A developer who wants to manage plugins programmatically for a Claude Enterprise organization needs a credential from the organization's primary owner. That person opens claude.ai, goes to **Organization settings**, and selects **API**, which leads to the API settings page at `https://claude.ai/admin-settings/api-access`. The key generated there is an Enterprise Admin API key, the type that Plugins API endpoints require.